**Q: I'm migrating a Claude Opus 5.5 desktop-automation job from Amazon Bedrock to Google Cloud. Does the computer use tool definition need to change?**

Yes, if the job uses `computer_20251124`. Claude Opus 5.5 still accepts that beta tool version on Amazon Bedrock, but on Google Cloud it accepts only `computer_toolset_20260801`, which is GA and takes no beta header. The first-party Claude API has the same toolset-only rule for this model.

Claude Sonnet 5.5 splits the same way: only the toolset on the Claude API and Google Cloud, with `computer_20251124` still accepted on Bedrock. If any of your jobs run the older `computer_20250124` with Sonnet 5.5, no platform helps, because that model rejects it everywhere.